**My teammate needs to call the Claude API. Can I email her my key? And while I'm at it, should I paste it into my Anthropic support ticket so they can see what's wrong?**

No to both. Treat a Claude API key the way you treat your personal password and keep it confidential. Your teammate should obtain her own key, as should anyone else who needs access to the Claude API.

Support tickets are not an exception. Leave the key out of public discussions, emails and support tickets, even when the exchange is only between you and Anthropic. Someone who gets hold of the key and uses it incurs charges on your behalf.